`ant beta:files list` is the CLI form of `GET /v1/files`, the Files API call that lists one Claude Managed Agents session's files when it is filtered by `scope_id`. The filter requires the beta header `managed-agents-2026-04-01`, which you pass explicitly. The SDK methods are `client.beta.files.list()` (Python, TypeScript, Ruby), `client.Beta.Files.List()` (Go, C#), `client.beta().files().list()` (Java, Rust) and `$client->beta->files->list()` (PHP). In Python the header goes in `betas`:

```python
files = client.beta.files.list(
    scope_id="sesn_abc123",
    betas=["managed-agents-2026-04-01"],
)
```